Why would the first part of an agent's reply be missing from a Claude Managed Agents stream in Go? One cause is order. A session's event stream hands over nothing that happened before it opened, so a program that sends its message and opens the stream afterwards does not receive events emitted in between. The fix is to open with `client.Beta.Sessions.Events.StreamEvents` and only then call `client.Beta.Sessions.Events.Send` (both in the Go SDK's beta namespace).

```go
// 1. open
stream := client.Beta.Sessions.Events.StreamEvents(ctx, session.ID, anthropic.BetaSessionEventStreamParams{})
defer stream.Close()

// 2. send (params is an anthropic.BetaSessionEventSendParams holding the user message)
if _, err := client.Beta.Sessions.Events.Send(ctx, session.ID, params); err != nil {
    panic(err)
}
```